**Pointing a workflow at a file of extra security categories**

To get your own vulnerability categories checked in a GitHub Actions security review, write them into a text file and give the review step its path. A location such as `.github/custom-security-categories.txt` is the documented example. The path goes under the step's `with:` key, as the value of `custom-security-scan-instructions`, in a step that runs the Claude Code Security Reviewer Action through `uses: anthropics/claude-code-security-review@main`.

```yaml
- uses: anthropics/claude-code-security-review@main
  with:
    custom-security-scan-instructions: .github/custom-security-categories.txt
```